**Q: My API key is exported in my shell, but when my test script launches my MCP server over stdio, the server acts like it's missing. Am I right that the child process doesn't get my whole environment?**

Yes. In v2 of the MCP TypeScript SDK, `StdioClientTransport`, the client transport that starts a server as a child process, hands that process only a safe default environment: `PATH`, `HOME`, and similar variables. API keys and any other settings have to be listed in the `env` option. Spread the defaults first, then add your own variables:

```typescript
new StdioClientTransport({
  command: "node",
  args: ["dist/index.js"],
  env: { ...getDefaultEnvironment(), EXAMPLE_API_KEY: process.env.EXAMPLE_API_KEY ?? "" }
})
```

`getDefaultEnvironment` is imported from `@modelcontextprotocol/client/stdio`.